Claude Approvals, the Claude Ship beta agent that applies a team's written approval policy to pull requests, comes with a rollout recommendation from Anthropic. For most customers, Anthropic advises turning it on first in observe-only mode to build confidence. Configuring branch protection to require Claude Approvals' green light is meant to come after that stage.